For a board slide, the developer of a gardening-advice chatbot pulls September's Claude usage day by day and model by model, then adds up the rows in a loop to get one figure.

The loop is unnecessary. Claude Platform's Usage and Cost Analytics API (beta) returns a single row that totals the whole range when the request has neither `group_by[]` nor `time_bucket_width`. With the Python SDK, which adds the beta header itself:

```python
client = anthropic.Anthropic()

rows = client.beta.organization.analytics.usage.list(
    starting_at="2026-09-01T00:00:00Z",
    ending_at="2026-10-01T00:00:00Z",
)

for row in rows:
    print(row.usage.total_tokens)
```

If the board later asks for a breakdown, `group_by[]` names the dimensions (attributes such as model or workspace) to split on, up to five of them. The response then has one row per combination, so `group_by=["model", "workspace_id"]` produces a row for each model and workspace pairing.